The WisdomAI harness, the runtime component of the WisdomAI plugin for Claude, does five things according to its marketplace listing. It selects the right context for each question. It enforces row- and column-level security for the person asking. It optimizes execution for the underlying platform. It verifies results, and it repairs failed queries. The listing presents these steps as the way the harness applies the access that connectors provide and the definitions that catalogs and semantic layers provide.